A scANVI model for single-cell integration can be trained without an scVI model to start from, although Anthropic's bio-research plugin recommends initializing from scVI. In this alternative, `scvi.model.SCANVI.setup_anndata(adata, layer="counts", batch_key="batch", labels_key="cell_type")` registers the data with its cell type labels. The model gets 30 latent dimensions and two layers:

```python
scanvi_model = scvi.model.SCANVI(adata, n_latent=30, n_layers=2)
scanvi_model.train(max_epochs=200)
```

The scvi-tools skill's `scrna_integration.md` lists this route as Option A, training scANVI from scratch.